**Missing `anthropic-beta` header on Ruby Models requests, with no exception**

A Models request that runs cleanly but goes out without its `anthropic-beta` header is a silent failure to watch for in the Claude Ruby SDK for API version `2026-10-21`. It happens when `betas:` is still given to the non-beta `client.models.list` or `client.models.retrieve`. No exception points to the problem, so search your code for those calls. The namespace that does send the header is `client.beta.models`:

```ruby
page = client.beta.models.list(betas: [beta])
```